**Inherit** is what the Claude Tag **Model** setting shows on a Slack workspace or channel that has no model setting of its own. Such a scope takes its model from its parent, and a channel's own setting overrides its workspace's. The line under the setting names the model in use and the scope it comes from. To keep sessions on a chosen model, set a specific model in the organization's **Model** row instead of leaving it unset, and every scope without an override follows it.